After installing the Zoom plugin for Claude from anthropics/knowledge-work-plugins, a freelance web developer looks for a slash command that opens the plugin's detailed material on tokens, and he cannot find one. The reason is in the header of the `zoom-oauth` skill:

```yaml
name: zoom-oauth
user-invocable: false
```

The skill is background reference for Zoom auth and token lifecycle behavior, not a workflow that he starts himself. It tells readers to prefer `setup-zoom-oauth` first, and the plugin lists that one as the slash workflow `/setup-zoom-oauth`, which chooses the auth model, scopes and redirect flow for a Zoom app. He begins there. The `zoom-oauth` skill comes second, for the exact flow, scope and error details.